**The four stages of the canva-creator example**

The canva-creator skill in Anthropic's small-business plugin includes a worked example of a boutique's summer campaign, organized into four stages. Stage 1 is the posting calendar, which is presented to the owner for approval. Stage 2 is Canva asset generation. Stage 3 is caption drafts. Stage 4 is HubSpot staging, where the campaign is created and the social posts are placed in a scheduled queue.